**Agents built with Claude's thinking**

Thinking, the Claude API feature that lets Claude reason through a problem, gives an agent two abilities: the agent can reason between tool calls, and it can keep its reasoning from one turn to the next. A small inventory agent is one example of a program that can be built this way. Which earlier thinking blocks, the response blocks tied to that reasoning, stay in the context depends on the Claude model.